**Do I have to speak the socket protocol to the Idira SWA Agent myself in Python, or is there something simpler for getting a token the Anthropic SDK can use?**

A third-party library handles it. Run `pip install spiffe` and create a `JwtSource`, which connects to the Idira Secure Workload Access (SWA) Agent socket named in `SPIFFE_ENDPOINT_SOCKET`. Then wrap the fetch in a small function, called a token provider:

```python
from spiffe import JwtSource

AUDIENCE = "https://api.anthropic.com"

jwt_source = JwtSource()


def fetch_jwt_svid() -> str:
    svid = jwt_source.fetch_svid(audience={AUDIENCE})
    return svid.token
```

Two details matter. `audience` takes a set of strings, here holding only the Anthropic audience. The function returns `svid.token`, the JWT-SVID as a string, rather than the `svid` object. Pass the function to the Anthropic Python SDK as `identity_token_provider` in `WorkloadIdentityCredentials`.